**Measuring agent token lifetime around an upgrade**

Does your service cap how long an agent token from self-hosted Claude Managed Agents can live? Count from the `iat` claim. Upgrading from 0.17.0 or earlier adds a second time claim that sits 15 seconds earlier than `iat`, named `nbf`. Tokens issued by the old release lack it, so a verifier should leave `nbf` optional for as long as a rollback remains possible.